A freelance programmer asks Claude Sonnet 5 for help with a charting library that shipped a major rewrite in March 2026. The suggestions keep using the older function names, and he has started correcting them by hand without knowing why they appear.

The timing points to the knowledge cutoff, which is the date up to which a Claude model's training data extends. Claude Sonnet 5 was trained on data up until January 2026, and it may not be aware of information from after that month. A rewrite released in March 2026 is two months past that line, so Claude Sonnet 5 may not have accurate information about it. He should compare the library's release date with the model's cutoff and verify newer names in the library's own reference. Claude Sonnet 5.5 has a later cutoff, June 2026, though the same warning applies beyond that date.